# How to Resolve a Claude Model Alias to a Model ID with curl

Suppose a configuration file names a Claude model, and you want to know which model ID that name corresponds to. The Get a Model endpoint of the Claude Models API answers this, because its response can resolve a model alias to a model ID and also gives information about the model.

**Step 1. Put the name in a variable.** Set `MODEL_ID` to the string from your configuration. You do not have to decide first whether it is an alias or an identifier, since the `model_id` path parameter is a string that takes either one. Set `ANTHROPIC_API_KEY` to your API key.

**Step 2. Send the request to the Claude API.**

```bash
curl https://api.anthropic.com/v1/models/$MODEL_ID \
    -H 'anthropic-version: 2026-10-21' \
    -H "Authorization: Bearer $ANTHROPIC_API_KEY"
```

The model name travels in the URL path, and the key travels as a bearer token in the `Authorization` header.

**Step 3. Check the headers you need.** Get a Model lists two optional headers, both strings: `anthropic-version` and `anthropic-workspace-id`. The command above sends the first with the value `2026-10-21` and omits the second.

**Step 4. Read the model ID from the response.** Look at the `id` field of the returned JSON. In the endpoint's example response, `id` is `"claude-opus-5-5"`. The same example reports `display_name` as `"Claude Opus 5.5"`, `line` as `"opus"` and `lifecycle` as `"active"`, so one request gives you the ID along with a readable name and the model's lifecycle value.